A grant-finding service for nonprofits runs long web research jobs. Its loop continued paused jobs by resending the last assistant message. After the team switched on a beta feature for resuming messages, some continuations began failing with a 400 error.

The feature is Resumable Messages, which is in beta, and it changes how a paused web search turn continues on the Claude Messages API. The API marks a paused long-running turn with `stop_reason: "pause_turn"`. If the request enables Resumable Messages, that response is continued with its resumption token. A continuation request that enables the feature but carries no token can return a 400.

The service should keep the token from each paused response and use it in the continuation. Its search limit also behaves differently: with a resumption token, `max_uses` applies to each request, so the whole turn can exceed that number of calls.